The Zoom plugin's React Native troubleshooting guide, part of its video-sdk skill in anthropics/knowledge-work-plugins, gives three practices for Zoom Video SDK event callbacks that appear inconsistent. Listeners should be registered before the session join where that is possible. The same listeners should not be duplicated across multiple screens. Each listener should also be cleaned up or unsubscribed on unmount, the point at which a React Native component is removed.